Farah, a grant writer for a youth soccer league, is about to ask Claude for an impact report. She has listed her data and sections but said nothing about readers, reasoning that the numbers are the same for everyone.

Claude should be told who will read the report and what matters to them, because the same data tells different stories depending on who needs to be convinced. Three common audiences differ:

- **Foundation officers** care about cost-effectiveness and scalability.
- **Board members** need strategic insights and risk assessment.
- **Individual donors** respond to personal stories and community impact.

Her report goes to foundation officers, so she adds a line such as: "This will be read by foundation program officers who care about cost-effectiveness and scalability." For a mailing to individual donors, she would instead name them and their interest in personal stories and community impact.